An HR manager at a hospital group wants to learn why shift handovers take so long, and she plans to ask the nurses and ward clerks directly. Setting up dozens of interviews and keeping track of who has answered is the part she dreads.

With the Ontora connector, she can organize these employee interviews through Claude. She defines what she wants to learn, then creates and edits an interview campaign, which in Ontora is a group of interviews around a shared topic. She adds the participants and tracks progress as the interviews run, and she can start, pause or resume the campaign. One warning from Ontora's marketplace listing matters before she begins: starting a campaign can send invitations to participants. She should therefore settle the participant list and her questions before asking Claude to start it.